An engineer at a bike-rental company is timing how long Claude takes to write route suggestions. She wants a stopwatch driven by the events about the reply as a whole, not those about individual pieces of content, and she searches autocomplete for methods starting with `TryPickMessage` or `TryPickRaw`.

In the Claude API C# SDK, a stream from `client.Messages.CreateStreaming(parameters)` yields `RawMessageStreamEvent` values, and TryPick methods test which kind of event each one is. Three of these methods have no `ContentBlock` in their name: `TryPickStart`, `TryPickDelta` and `TryPickStop`. The naming leaves out both `Message` and `Raw`, which is why her search led nowhere. Her stopwatch can begin when `TryPickStart` matches and end when `TryPickStop` matches. A call to `TryPickMessageStop` will not work, because the SDK has no method by that name.